**I assumed that if my `tool.check` hook crashes, Claude Code plays it safe and blocks the tool call. Is that right?**

That assumption is wrong. When a Claude Code mod's `tool.check` hook throws or times out, the tool call gets the decision it would have received without the mod. If your hook would have denied a command that a permission rule allows, a crash or timeout means your denial never applies.

To refuse the call in that situation, add a `.catch` handler, chained onto the registration that `on` returns, and have it return a deny decision:

```javascript
{ decision: 'deny', reason: 'the reason' }
```

This handler is separate from any `try`/`catch` block inside the hook's body. It's worth adding whenever your `tool.check` hook, which handles the event where Claude Code decides whether a call may run, acts as a guard.